**Q: How does an agent in a Claude Code plugin pick up per-project settings?**

An agent gets them through its instructions. The plugin-settings skill in Anthropic's plugin-dev toolkit shows an agent that is told to check for the plugin's `.local.md` settings file and, if the file is present, to parse its YAML frontmatter and adapt its behavior to the fields there:

```markdown
---
name: configured-agent
description: Agent that adapts to project settings
---

Check for plugin settings at `.claude/my-plugin.local.md`.
If present, parse YAML frontmatter and adapt behavior according to:
- enabled: Whether plugin is active
- mode: Processing mode (strict, standard, lenient)
- Additional configuration fields
```

In this example, `enabled` says whether the plugin is active, and `mode` selects strict, standard or lenient processing.